Nikolai Jackson, a property manager, wants to send a lease to attorneys from inside Claude. Two practical questions come first. He has never been a client of the firm, so he wonders whether he must register somewhere beforehand, and he would like to know who can see what he uploads.

The connector in question belongs to General Legal, a law firm listed in the Claude marketplace. Using the General Legal connector requires a General Legal account. Someone who already has one signs in with it, and someone in Nikolai's position can create one while connecting, so no earlier registration is needed.

On visibility, General Legal's listing states: "Your documents are only visible to your own organization." That statement is the firm's own claim, and for Nikolai it applies to the lease he plans to upload.